# Questions and answers: where Claude Code plugin problems are reported

**My plugin's `commands` directory seems to be ignored, but the Errors tab shows nothing about it. Where do I look?**

Open the `claude --debug` log at `~/.claude/debug/<session-id>.txt`. The warning `No commands found in plugin <name> custom directory` is written only there. Neither the session nor the **Errors** tab displays it.

**What does that warning mean?**

The full line ends with `Expected .md files or SKILL.md in subdirectories.` Claude Code found the directory that the manifest's `commands` path names, but the directory had no `.md` files and no subdirectory with a `SKILL.md`. Either add the command files or take the path out of the manifest.

**I host a marketplace, the catalog users install plugins from. One user can't install a plugin and another can't load it. Is that the same problem?**

It can be, if they added the marketplace by its `marketplace.json` URL and the entry's `source` is a relative path. The failure reads differently at each stage. At install time the message is `its marketplace entry path does not stay inside the marketplace directory`. For a plugin that is already installed, loading fails with `Plugin source path refused`.

**What does validation report, and how do I tell which plugin a message is about?**

Run this in the marketplace directory:

```shell
claude plugin validate .
```

It reports on the marketplace file itself and on each entry whose `source` is a local path. Messages about an individual plugin carry the prefix `plugins[N] plugin.json →`, as in `plugins[1] plugin.json → json: ...`, and the text after the prefix is the same message that validating a plugin produces.